**Seeing the latest events at the top during post-pause cleanup**

After unpausing an agent on a self-hosted Claude Managed Agents server, an administrator has to confirm that leftover turns are over, in the agent's sessions that haven't ended and in those of coordinators that use it and aren't paused. Each check starts with a lone `user.interrupt` event and a wait of a few seconds. The administrator then reads the status and inspects the most recent events. They appear first when the list request sets `order` (`Order` in C# and Go) to `desc`.